A hard-coded 1,568 in image handling code is a sign of trouble when moving to Claude Haiku 5.5. That number is the standard tier's threshold, in both pixels on the long edge and visual tokens, used by Claude Haiku 4.5 and earlier Haiku models. If rescaling logic keeps limits other than the new model's, points and bounding boxes can land in the wrong place while nothing reports an error. The values to substitute are Claude Haiku 5.5's long-edge limit of 2,576 pixels and its visual-token limit of 4,784.